**When would I move away from the usual weights on DCF, comps and precedent transactions?**

The valuation-methodologies reference of the initiating-coverage skill, in the equity-research plugin of Anthropic's anthropics/financial-services repository, names four grounds for adjusting the weight that each valuation method carries. The first is confidence in forecasts: higher confidence means a higher weight on discounted cash flow (DCF). The second is market conditions, since a bull or bear market affects how reliable trading comps are. M&A likelihood is the third: precedent transactions get more weight if the company is in play or its industry is consolidating. The last is company maturity. Mature companies get a higher weight on comps, and growth companies get a higher weight on DCF.